Appointment reminders for a veterinary clinic are drafted by a service that trades its identity provider's JWT for a short-lived Anthropic token. The trade works every time, yet one Claude API call answers `403`. The developer has spent an afternoon re-minting JWTs and re-checking the issuer URL, with no change.

That effort is aimed at the wrong step. Under Workload Identity Federation (WIF) on Claude Platform, a `403` that follows a successful token exchange means the exchange did its job and the minted token's scope does not grant access to that endpoint. The scope comes from the federation rule, the configuration that Anthropic evaluates the JWT against, and the exchange response reports the granted value in its `scope` field. Look up the rule's `oauth_scope` and compare it with the OAuth scopes that the failing endpoint needs.